A bid can be vague or silent on points a buyer cares about, and the record should not fill those gaps. An unstated currency stays null rather than being guessed. Silence on quality clauses becomes `not_stated` and does not count as acceptance. A loose phrase such as "about a week" is preserved as written, with the split fields left null, because it is not tied to a named event. These are bid-ingestion rules of the supplier-quote-request skill in the Claude for Manufacturing plugin.